A developer of a survey builder rejects incoming authorization requests because `client_id` doesn't match the OAuth app she created in the Claude Console. The rejected URLs look like this:

```text
https://auth.example.com/authorize?response_type=code&client_id=CLAUDE_CLIENT_ID&...&idp_hint=claude
```

This is Claude's request in the beta flow for signing up with Claude from a connector. After a person clicks **Continue with Claude** while adding the connector, Claude sends the browser to the survey builder's authorization endpoint with `idp_hint=claude` attached. The value shown as `CLAUDE_CLIENT_ID` is the client ID that her own server uses for Claude. It is not her OAuth app's client ID, so comparing the two is the wrong check. She should validate this request like any other authorization request from a client. Because signing in with Claude is a Beta Service, parameters can change.